The automation library behind an online-course platform's quiz tester can capture script errors, yet it has no way to hold a mouse button or a key down. The developer's stopgap is a prompt sentence asking Claude not to try.

The browser use tool on the Claude API lets the toolset entry describe the executor's real abilities, adding an optional member and withholding default ones together:

```json
{
  "type": "browser_toolset_20260801",
  "configs": {
    "read_console": { "enabled": true },
    "left_mouse_down": { "enabled": false },
    "left_mouse_up": { "enabled": false },
    "hold_key": { "enabled": false }
  }
}
```

The three disabled members vanish from the definition that Claude receives, and unlisted members keep their defaults. Removal is no guarantee that Claude never names one of them, so the executor, the application code that runs each browser call, keeps a branch that answers such a call with an error result.